**Objects under `verify/` in an EFS bucket: whose are they?**

They are probe objects, written by the verify role that "Test setup" and later checks use. In the Amazon S3 Terraform setup file for a customer-held bucket under Claude Platform's Enterprise Frontier Safeguards (EFS), the `ProbeUnderVerifyPrefix` statement allows `s3:PutObject`, `s3:GetObject`, `s3:GetObjectVersion`, `s3:DeleteObject` and `s3:DeleteObjectVersion` on `verify/*` and `safeguards-data/verify/*`. `ListVerifyVersions` adds `s3:ListBucketVersions` for the same two prefixes.

Beyond probes, the role can read the bucket's configuration through `ReadBucketConfiguration`. It may also call `kms:GenerateDataKey` and `kms:Decrypt` on the bucket's key, but a `kms:ViaService` condition means those two calls work only through S3.